A resolution of 300 dpi, a plain white or light grey background, and a crop and size matched to the selected passport or ID format are what the finished image has. These are the output properties of Passport & ID Photo, a Claude marketplace plugin that builds passport and ID photos from pictures in the user's MegaScenes library.